**New to this: how will I know the login went through?**

*I've been asked to try out a connector for an internal MCP server that our team exposes through an MCP tunnel in Claude Enterprise. It uses OAuth with our identity provider. I don't know what result to report back.*

Look at the connector's status in claude.ai. Start from your own connector settings, on a device that can reach the authorization endpoint (the identity provider's sign-in URL), and connect the connector. You then sign in and approve access. When OAuth sign-in through the tunnel is working, the connector shows as connected after those two actions, and that status is the result to report. Any other outcome means the symptom should be looked up in the sign-in troubleshooting entries.